**`additionalProperties` in a strict tool's schema**

`"additionalProperties": false` is a JSON Schema setting in a tool's `input_schema` for the Messages API. It means the tool input can't carry any field that the schema doesn't name. Strict tool use, the feature enabled with `"strict": true` that makes Claude's tool input match the schema, requires this setting on every object in the schema. In the example below, `drawing_set_id` is the only field the input may contain.

```json
{
  "type": "object",
  "properties": {"drawing_set_id": {"type": "string"}},
  "required": ["drawing_set_id"],
  "additionalProperties": false
}
```